Yuki, a front-end developer at a museum, has a designer's mock for a new exhibition page. After each attempt by Claude she opens the page, compares it with the mock, and types notes such as "the header is too tall." She is acting as Claude's eyes.

For UI work, Claude Academy's AI-native SDLC playbook says to close the feedback loop, Claude's means of verifying its own work, with a visual check. Yuki gives Claude a browser or screenshot tool, gives it the mock, and lets it iterate. Each round has four moves: implement, screenshot, compare, and adjust.

She shouldn't expect a match on the first try. Two or three rounds is normal, and the result should improve with each one.